Getting a second mount attempt for a stalled self-hosted Claude Managed Agents session requires a new claim of its work. When the SDK worker (Python, TypeScript or Go) can't mount a memory store, for example because `/mnt/memory` isn't writable or a leftover directory is in the way, it fails the work item, and the session stays `idle` with `requires_action` and no error event. Correct the problem on the host before anything else. The work then goes back on the queue, to be claimed and mounted again, when you send `user.interrupt`.